Ahmed is writing the dependency list for a weather-data tool server by hand and wants version ranges to start from. His server will only run locally over standard input and output, so he suspects that some entries are unnecessary.

The template package.json in the SDK v2 guide of Anthropic's mcp-builder skill lists these dependencies for an MCP (Model Context Protocol) TypeScript server:

```json
"dependencies": {
  "@modelcontextprotocol/express": "^2.0.2",
  "@modelcontextprotocol/node": "^2.1.1",
  "@modelcontextprotocol/server": "^2.3.1",
  "express": "^5.1.0",
  "zod": "^4.2.0"
}
```

`@modelcontextprotocol/client` at `^2.3.1` appears among the dev dependencies. Ahmed's suspicion is right: a stdio-only server can drop `express`, `@types/express` and the two adapter packages, `@modelcontextprotocol/express` and `@modelcontextprotocol/node`. That leaves `@modelcontextprotocol/server` and `zod` as his runtime dependencies.